**Reporting an internal failure on an MCP resource request**

Two kinds of failure get different codes when an MCP server processes a request for a resource (URI-identified data offered as language model context). A resource that doesn't exist calls for `-32602`, which is mandatory. A fault inside the server is a separate matter, and for that the 2026-07-28 Model Context Protocol specification recommends, at the SHOULD level, a JSON-RPC error with code `-32603`.